An engineer at a logistics company copied a starter program in Rust to summarize delivery notes. The program picks its Claude model with this code:

```rust
let params = MessageCreateParams::builder()
    .model(Model::ClaudeOpus5_6)
    .max_tokens(1000)
    .messages([question])
    .build();
```

Here `question` is the user message sent through the Rust SDK. His manager asks whether that model is the right choice for the job and how its price stacks up against the alternatives. The engineer had planned to assemble a spreadsheet from forum posts.

Claude Platform already offers that comparison. The Models overview, at https://platform.claude.com/docs/en/models/overview, sets Claude models against one another by capability and by cost, which are the two things the manager asked about. The engineer can read it, weigh what the summaries demand against what each model costs, and then decide which model to pass to `.model(...)`.